**Headers for Get file metadata**

`anthropic-version` and `x-api-key` are the two headers listed for the Claude Compliance API endpoint `GET /v1/compliance/apps/chats/files/{claude_file_id}`, which retrieves metadata for a file referenced in chat messages. Both take string values. Only `x-api-key` is marked optional; `anthropic-version` carries no such marking. A request sets the version header with a value like this:

```
anthropic-version: 2026-10-21
```